The Claude Enterprise plan came with a data commitment from Anthropic when it was announced on September 10, 2024. Anthropic told prospective customers that their data is protected and wrote: "We do not train Claude on your conversations and content." The statement followed Anthropic's claim that Claude makes an organization's knowledge easier to share and reuse across the individuals on a team.